**Q: I'm new to Zoom development. My app only needs to show the signed-in person their channels and who is in them. Which permission fits?**

The classic OAuth scope `chat_channel:read` matches that job; its description is "View current user's team chat channels". A scope is the permission your app requests during OAuth authorization. The Zoom plugin in Anthropic's knowledge-work-plugins repository lists seven APIs for this one. List user's channels, Get a channel and Search user's or account's channels deal with the channels themselves. List channel members and List channel administrators show who belongs to a channel. The last two concern mention groups: List channel mention groups and List the members of a mention group.